**Briefing: ScriptSense and Jumpcut's results with Claude**

**Product.** ScriptSense is Jumpcut's Claude-powered tool for cutting the hours an entertainment team spends analyzing each screenplay. A team uploads a script and receives comprehensive script coverage in seconds. Coverage here means a report on the script, and it ranges from scene summaries to character breakdowns to similar titles. Anthropic's case study names Claude 3 Opus as the model Jumpcut uses.

**Reason for the model choice.** Kartik Hosanagar, Chairman and Founder of Jumpcut, explained the decision in terms of subtext: "In storytelling, subtext matters. Other foundation models required significant prompt engineering and still weren’t able to capture the nuances of what made a script unique. Claude analyzes scripts more effectively and produces work that sounds more human, all with significantly less prompt work."

**Effect on quality.** Once Claude was integrated, Jumpcut observed a dramatic increase in two things: the quality of the generated coverage and the satisfaction that users reported. The coverage began to pick up nuances in complex screenplays that had previously been missed. Certain types of humor and implied character motivations are the two examples the case study gives.

**Effect on the business.** The case study says the higher quality of coverage allowed Jumpcut to close several key enterprise deals. At the time of the case study, users at 200+ companies were using ScriptSense, and they had saved 35,000+ hours in reading scripts.